A developer building a bookkeeping assistant has been assembling the model name, the instructions and the tool list by hand each time a customer starts a job, and the copies have begun to drift apart. In Claude Managed Agents, a beta that uses the header `anthropic-beta: managed-agents-2026-04-01`, the first step is always to create an agent, the object that holds this configuration. The fields `model`, `system`, `tools`, `mcp_servers` and `skills` sit at the top level of the CreateAgent request body. A session, which is a run of that agent, then refers to it by ID.

```json
{
  "name": "Bookkeeping assistant",
  "model": "claude-opus-5-6",
  "system": "You reconcile monthly ledgers.",
  "tools": [{ "type": "agent_toolset_20260401" }],
  "skills": [{ "type": "anthropic", "skill_id": "xlsx" }]
}
```

In Python and TypeScript the method is `client.beta.agents.create`; in Go it is `client.Beta.Agents.New`. The SDK adds the beta header automatically.